**Printing only Claude's replies from an Agent SDK run**

Claude's replies share the Claude Agent SDK's `query()` stream with a system init message, tool results, and a final result message, so printing them takes a filter. Python tests the class with `isinstance` against `AssistantMessage`. TypeScript compares `message.type` with `"assistant"`, and its content is nested one level deeper.

```python
from claude_agent_sdk import query, AssistantMessage

async def main():
    async for message in query(prompt="Help me write a Python function"):
        if isinstance(message, AssistantMessage):
            print(message.content)
```

```typescript
import { query } from "@anthropic-ai/claude-agent-sdk";

for await (const message of query({ prompt: "Help me write a Python function" })) {
  if (message.type === "assistant") console.log(message.message.content);
}
```